`web_fetch_20260318`, passed as the only entry in `tools` with the Anthropic Python SDK, gives `claude-opus-5-6` web fetch with dynamic filtering, meaning Claude can filter fetched content with code before it reaches context. That filtering runs on the code execution tool, which the API turns on for the request by itself.

```python
import anthropic

client = anthropic.Anthropic()

response = client.messages.create(
    model="claude-opus-5-6",
    max_tokens=4096,
    messages=[
        {
            "role": "user",
            "content": "Fetch the content at https://example.com/research-paper and extract the key findings.",
        }
    ],
    tools=[{"type": "web_fetch_20260318", "name": "web_fetch"}],
)
print(response)
```